**File boundaries in Claude Code 2.1.327**

Claude Code, Anthropic's agentic coding tool for the terminal, checks the paths that a session touches against its working directories. Version 2.1.327 redrew that boundary in several places.

The path checks themselves became stricter. Claude Code began refusing some symbolic links. It also changed what counts as inside a working directory, so some paths now ask for permission.

The setting `permissions.blockReadsOutsideWorkingDirectories`, which concerns reads beyond the working directories, gained a wider reach over shell commands. In bypass mode and auto mode, two of Claude Code's permission modes, it now asks about more Bash commands, and in auto mode it denies some of them. When a Bash command names a path that falls under a Read or Edit deny rule, the setting now refuses it in more cases where it used to ask.

Worktree sessions have their own boundary rules. The `--worktree` flag starts Claude Code in a worktree, and `--add-dir` names an additional folder. When the `--add-dir` path is relative and points beside the launch folder, the Bash sandbox now receives that folder, not a folder beside the worktree. When the relative path points above the launch folder, as `..` does, some `--worktree` starts now give the Bash sandbox only the worktree. A `--bg` (background) session started that way also gets only the worktree.

One further Bash change concerns size instead of location. A command whose variables expand to very long text is denied, and the denial message says to use shorter values or a file.